`ClaudeRunnersBelowFloor`, `ClaudeOrchestratorSessionsWaiting`, `ClaudeOrchestratorQueueWaitHigh`, and `ClaudeOrchestratorAbsent` are additional Prometheus alert rules for Claude Code self-hosted environments, a public beta on Team and Enterprise plans. They alert you when runners (the processes executing cloud sessions on your hosts) are lost, sessions wait, or the orchestrator that starts runners is down. `ClaudeRunnersBelowFloor` belongs to a fixed fleet, and the other three belong to on-demand runners. Load them beside the sample runner and orchestrator alert rules.